Public sector teams that wanted to use Anthropic's Claude Code or Claude Cowork gained a way to do so on the desktop in July 2026. An Anthropic announcement dated July 7, 2026 said that both products could now be used by those teams, with the status of public beta. The application that offers the two is Claude for Government Desktop.